"Let's configure two ways to log in, in case one breaks," suggests a developer at a library consortium. Their interlibrary-loan agents run on a self-hosted Claude Managed Agents server that keeps vault credentials in HashiCorp Vault.

With `secret_store.type: hashicorp_vault`, the server takes exactly one login method, so the team has to choose among three:

- **`token_file`**: `secret_store.token_file` is the path of a file holding a Vault token. Another process, such as Vault Agent, keeps that token current.
- **`kubernetes`**: this requires `secret_store.kubernetes.role`, the Vault role that the server logs in as.
- **`approle`**: this requires both `secret_store.approle.role_id`, the ID of the AppRole role, and `secret_store.approle.secret_id_file`, the path of a file with the role's `secret_id`.

The consortium runs no Vault Agent and no Kubernetes cluster, so it sets the two `approle` keys and removes the settings for the other methods.